**Quality control in the scvi-tools label transfer reference**

The label transfer reference in the scvi-tools skill of Anthropic's bio-research plugin (knowledge-work-plugins repository) describes two quality control checks for cell type predictions made by scANVI, the model used to transfer labels from an annotated reference to unannotated query data. The first is confidence filtering, which splits query cells by their `prediction_score`. The second is marker validation, which looks at the expression of known marker genes in the cells assigned to each predicted cell type.